**Q: Am I correct that MakeBox for GoHighLevel lets Claude look at the AI agents that exist in a GoHighLevel location?**

You are. The MakeBox for GoHighLevel plugin in the Claude marketplace has a skill for this, `makebox-ghl-ai-agents`. It inspects the available GoHighLevel AI agents, and it also inspects knowledge-base resources. Both kinds of inspection take place in an authorized location. The agents in question are GoHighLevel's AI agents, and the verb in the listing is "Inspect", so the skill is described as a way to examine what is available. Like the rest of the plugin, it belongs to a package that connects the GoHighLevel CRM to Claude through MakeBox MCP (Model Context Protocol).